**How do I ask Claude a follow-up in Rust without rebuilding all the parameters from scratch?**

Reuse the parameters you already have. In the Anthropic Rust SDK (in beta), `create()` accepts a reference, so sending `&params` leaves the value in your hands. After the reply arrives, append it and your next user message with `add_message()`, then send again:

```rust
let reply = client.messages().create(&params).await?;
let params = params
    .add_message(reply)
    .add_message(MessageParam::user("Tell me more."));
let reply = client.messages().create(&params).await?;
```

Here `params` is a built `MessageCreateParams`. Claude's reply goes straight into `add_message()` as it came back, followed by the new question. The calls chain and return the extended parameters, which this example binds to `params` again. Repeat the pattern for each further turn.